Nonprofit staff use a grant-writing tool to check a draft proposal against four funders' lengthy guidelines. The developer's Claude API prompt for Claude Opus 5.6 reads like an email: it opens with "Which funder fits this proposal best?" and attaches all five texts underneath.

Moving that one sentence is worth trying. For long inputs of 20k+ tokens, the question belongs after the documents rather than before them. In tests, a query placed at the end improved response quality by up to 30 percent, and the gain was strongest on complex, multidocument inputs. The figure is an upper bound from tests rather than a promise for every prompt, but five dense texts compared against each other is the kind of input that benefits most.

```text
{{DRAFT_PROPOSAL}}
{{FUNDER_A_GUIDELINES}}
{{FUNDER_B_GUIDELINES}}
{{FUNDER_C_GUIDELINES}}
{{FUNDER_D_GUIDELINES}}

Which funder fits this proposal best, and why?
```